**Q: Before I build a dashboard on it, what does each key look like in the organization key list?**

The example response for the Claude API's List API Keys endpoint, `GET /v1/organizations/api_keys`, shows one key object in the `data` array with eleven fields:

- `id`, such as `apikey_01BcDeFgHjKmNpQrStUvWxYz`
- `created_at` and `expires_at`, timestamps such as `2024-10-30T23:58:27.427722Z`
- `created_by`, an object with `id` and `type`
- `key_type`, shown as `"user"`
- `name`, shown as `"Developer Key"`
- `partial_key_hint`, an abbreviated form of the key
- `principal` and `scope`, both objects
- `status`, shown as `"active"`
- `type`, with the value `"api_key"`

Keep `type` and `key_type` apart: they are separate fields with different values.